A tool use conversation with Claude on Amazon Bedrock follows a fixed order of four turns: user question → assistant tool request → tool results → final assistant response. The user asks something, such as "What time is it?". Claude, as the assistant, replies with a request to run a tool. The developer's server supplies the tool's output in a user message. Claude then produces the answer that the user actually reads.